**Q: Once /create-viz has made my chart, what do I end up with? Just a picture on screen, or can I tweak it afterwards?**

A: More than a picture. The last step of the create-viz skill in Anthropic's Data Analyst plugin tells Claude to do four things: save the chart as a PNG file with a descriptive name, display it to you, provide the code it used so you can modify it, and suggest variations. The variations it mentions are a different chart type, a different grouping or a zoomed time range. The skill's tips add that charts are saved to your current directory as PNG files.